**A reviewer on my Java pull request said to swap `ofString()` for `ofBlocks()` if I want Claude tool output cached. Why would that matter?**

Your reviewer is right, because the cache setting needs a block to sit on. In the beta tool runner of Anthropic's Java SDK, a tool returns a `BetaToolResultBlockParam.Content`. The runner does not currently support `cache_control`, the field that enables prompt caching, on the outer `tool_result` block that wraps this content. The supported place is an inner text block. Building the content with `ofBlocks()` instead of `ofString()` lets you construct that text block yourself and set `cacheControl` on it:

```java
BetaTextBlockParam.builder()
    .text(largeResult)
    .cacheControl(BetaCacheControlEphemeral.builder().build())
    .build()
```

Wrap the result in `BetaToolResultBlockParam.Content.Block.ofText(...)` and put it in the list passed to `ofBlocks()`.